**Shown attestations, by kind of control**

An `attestation` object that the Claude Compliance API Security posture response shows on an automatic control is always an accepted risk. Manual controls show two values: Completed and Accepted risk. Automatic controls add a condition tied to the setting: an attestation is saved on a particular value, and it is not in effect while the value that the check reads differs from that one. Being shown and being in effect are separate matters, and the object's `state` field reports the second.